A developer at a greenhouse-supply wholesaler is about to send a third-party secret to the company's self-hosted Claude Managed Agents server from her laptop. She logged in earlier, the `ant` CLI has the `cma-server` profile that the login wrote, and she assumes the profile decides where the request goes.

The profile alone does not guarantee the destination. What keeps `ant` traffic on the self-hosted server is the environment variable `ANTHROPIC_BASE_URL`, set to the URL that she gave to `cma-server-admin login`:

```bash
export ANTHROPIC_BASE_URL=https://cma.example.com
```

When the variable is missing, `ant` can send a request to `api.anthropic.com` instead, even with the profile passed or activated. Any key, secret, or other data in that request goes there too. She sets the variable before running the command, and repeats the export in each new terminal. Claude Code and `docker compose` read the same variable, so she doesn't run them there.